Noor has just joined a robotics company as an automation engineer. She sends a Claude API call that depends on a feature she assumed her new employer's account already had, and it comes back forbidden. She wants to know whether she built the request wrong or whether the account lacks something.

The response has HTTP status 403 and the error code `remote_sessions_not_enabled`. The Claude API beta reference gives its meaning in one sentence: "Remote sessions are not enabled for the organization." The cause lies with the organization's state, so it is the account that lacks the feature.

For her error handling, Noor matches on `error_code`. The `details` field of this error is a `BetaRemoteSessionsNotEnabledErrorDetails` object, which contains `error_code: "remote_sessions_not_enabled"`.